Developers who want to explore schemas, write SQL, debug queries or manage clusters on CockroachDB while working in Claude Code can do so through a direct connection between Claude Code and their clusters. That connection, meant for hands-on database work, comes from the plugin listed under the name CockroachDB in the Claude plugin marketplace, and it is installed with `claude plugin install cockroachdb`.